How can a developer state a budget to a Claude model outright? Writing context awareness tags by hand is not the route: the Claude API injects those tags only for Claude Sonnet 4.5 and Claude Haiku 4.5, and developers never send them. The way to set an explicit budget is a feature that is in beta and requires a supporting model, called task budgets.